A student building a hobby project wants it to fetch one person's Zoom record and do nothing else. The broader user permissions come with long lists of calls that he would never use, and he asks whether something smaller exists.

It does. Zoom's classic OAuth scopes, the named permissions an app requests, are catalogued in a reference file of the Zoom plugin for Claude in the anthropics/knowledge-work-plugins repository. The scope `user_info:read`, described as "View user info", is associated with a single API: Get a user. By comparison, `user:read` lists that same API among 15. The spelling matters when he types it in: the name has an underscore, `user_info:read`. If the project later needs List users or Get user settings, those are not listed under this scope.